# Settled and unsettled: reading the open questions of MCP Events

SEP-3415, created 2026-10-05, defines the Model Context Protocol Events extension and has Final status. It still recorded several ideas as open questions, and these should not be mistaken for features.

**Reserved event types.** Names such as `mcp.resource.updated` with arguments `{uri}`, the `mcp.{tools,resources,prompts}.list_changed` family, and `mcp.task.updated` with arguments `{taskId}` were floated and not defined. For task progress, the mechanisms the SEP describes are polling `tasks/get` and receiving `notifications/tasks` while a `subscriptions/listen` stream is live.

**Several event names under one cursor.** The defined model is one event name per subscription. A cursor is the opaque marker a client uses to resume, and each subscription has its own. Wanting both `k8s.pod_phase_changed` and `k8s.oom_killed` means two subscriptions and two cursors. A subscription that spans names was marked wire-breaking if adopted.

**How error codes are allocated.** The SEP requests five general-purpose codes, but left undecided whether they should be new allocations or `InvalidParams` carrying typed `data`. Their meaning to a client is stated. They also appear inside `terminated` signals, which end a subscription, and there `Forbidden` tells the client to stop while `NotFound` and `Unsupported` tell it to rediscover and resubscribe.

**Implementation maturity.** The TypeScript reference implementation, typescript-sdk pull request #3209, provides server and client support for poll, push and webhook in the official MCP TypeScript SDK. It was placed under experimental `ext/events` subpaths and was still in review according to the SEP.